**Streaming only Claude's text in Python**

Printing Claude's reply as it is generated does not require inspecting each event type and pulling the text out by hand. The Python SDK can do the extraction, handing the loop plain text chunks that are ready to show:

```python
with client.messages.stream(
    model=model,
    max_tokens=1000,
    messages=messages
) as stream:
    for text in stream.text_stream:
        print(text, end="")
```

Passing `end=""` to `print` keeps the chunks running together without added line breaks. The interface that provides this is `client.messages.stream()`, read through its `text_stream` iterator.